**Inline carousel (MCP Apps)**

An inline carousel is an MCP App display mode that shows items side by side in the Claude conversation for browsing options. Users swipe or scroll horizontally to explore. It suits:

- Product listings or search results
- Location or venue options
- Media galleries
- Any set of comparable items

MCP Apps are interactive interfaces displayed within Claude's conversational flow.